`left_mouse_down` and `left_mouse_up` are two tools in the `computer` toolset of the Claude Messages API. The first, with input type `ComputerLeftMouseDownInput`, presses and holds the left mouse button at the current cursor position. The second, with input type `ComputerLeftMouseUpInput`, releases the left mouse button. Each has its own tool use block type, the object that describes a call to the tool.

```
ComputerLeftMouseDownToolUseBlock
  input: ComputerLeftMouseDownInput
  name: "left_mouse_down"

ComputerLeftMouseUpToolUseBlock
  input: ComputerLeftMouseUpInput
  name: "left_mouse_up"
```